Retries are used up and the request to the Compliance API Activity Feed still fails. A scheduled Security posture job should stop the run there, because the next run covers its entire 4-hour look-back window from the start. Longer trouble has a separate fallback. If runs fail or stop for more than 4 hours, the missed activities are picked up by the once-a-day pass with a 15-day window, called the daily re-read.